Reusing a Messages API stream handler for live agent text in Claude Managed Agents (beta) leaves it waiting for things that previews never send. No event opens or closes an individual content block, nothing is typed `content_block_delta`, and no stop event ends the previewed event. The format is simpler in shape and different on purpose: one `event_start` per previewed `agent.message`, then `event_delta` events and no other preview events. The delta type to match on is `content_delta`.